**Resumable Messages across clouds, with the Bedrock limits**

Resumable Messages resumes an unfinished Claude turn with a token, and it is offered as a beta on these platforms:

- Claude API
- Amazon Bedrock, except AWS GovCloud
- Amazon Bedrock `bedrock-runtime`, through InvokeModel only (not Converse), and also not in AWS GovCloud
- Claude Platform on AWS
- Claude Models on Google Cloud, Anthropic managed
- Claude Models on Google Cloud, Google managed
- Microsoft Foundry

Its beta header is `resumption-2026-10-08`.